**Q: I've got an empty project and want a shopping assistant for customers, and maybe something for our sellers too. With the Claude for commerce plugin installed in Claude Code, what do I run first?**

Start with this command:

```text
/scaffold-commerce-agent
```

It begins by interviewing you about your stack, then plays the plan back to you. After that it scaffolds the agent on the reference packages of Claude for commerce, the open-source commerce agent blueprint.

You can have it produce a shopping agent, which customers use inside your app, or a merchant agent, which serves the people running the store, including sellers on a platform. It can also scaffold both, which fits your case if you decide to cover the sellers.